A greenhouse-monitoring app on the Claude API has used its own tools for months. Its developer, Callum, has now attached a vendor's hosted tools too, and he is sketching a separate set of rules in the belief that tools living on someone else's server get called under different conditions.

The vendor's tools come from a remote MCP server, a server that gives remote access to services and tools through the MCP protocol, connected with the Anthropic MCP connector API. Once such a server is connected, its tools follow the same triggering behavior as any other tool that Claude can use. Triggering behavior means when a tool gets called.

Callum can drop the assumption behind his sketch. What he already understands about when the app's own tools are triggered carries over to the remote MCP tools. The server-specific part was the connection, which followed the vendor's instructions and credentials.